**Q: Does Claude Code blindly jump back into a worktree on resume? Ours come from a `WorktreeCreate` hook and have no git metadata, so I assume they'd be rejected.**

It checks first, and yours aren't rejected automatically. Before returning a resumed session to its worktree, Claude Code verifies that the worktree is still a checkout separate from the main one, and it declines to re-enter any worktree that fails.

For a git worktree, the check reads the worktree's git metadata. A worktree without git metadata, such as one a `WorktreeCreate` hook created, can pass the check, though Claude Code still refuses some cases. One is launching from inside a worktree that has no git metadata, so resume those sessions from the main checkout.